Account-wide or Organization-wide Enterprise Frontier Safeguards (EFS) causes two problems for a platform, a company serving Claude to its own end customers through Amazon Bedrock. First, it defeats end customer isolation: EFS belongs only on the projects of eligible end customers, each isolated in their own project, and the platform attests to each customer's eligibility separately. Second, requests that don't name a linked project, meaning a Bedrock project linked to an end customer's user profile, can fail with a 400 error.